Fifty epochs (`max_epochs=50`) is the limit for fine-tuning scANVI, the label-aware extension of scVI, when it starts from an scVI model trained with `max_epochs=200`. Fewer epochs are needed at this stage, according to `scrna_integration.md` in the bio-research plugin's scvi-tools skill, which recommends this order over training from scratch. The `unlabeled_category` argument serves partially labeled data. The handover between the two models is done by `from_scvi_model`:

```python
scanvi_model = scvi.model.SCANVI.from_scvi_model(scvi_model, labels_key="cell_type", unlabeled_category="Unknown")
```